A mobile team lead wants Claude Code to stop wading through build output and vendored libraries, and she wants that fixed for everyone at once. One colleague, though, maintains the tool that produces the generated code and needs those files.

Anthropic's May 14, 2026 article on large codebases recommends `.ignore` files to exclude generated files, build artifacts and third-party code. It also recommends committing `permissions.deny` rules in `.claude/settings.json`. Because that file is version-controlled, every developer on the team gets the same noise reduction without setting anything up.

The colleague is covered too. In some codebases the generated files are themselves the subject of the work, and developers who build code generators can override the project-level exclusions in their local settings. The rest of the team keeps the shared exclusions unchanged.